**Is there a separate confirmation event for custom tools in Claude Managed Agents, or does returning the result count as approval?**

Custom tools have no confirmation event of their own, and approval is a separate step from the result. A custom tool is one that you run in your own system. When its `agent.custom_tool_use` event has an `evaluated_permission` of `ask`, allowing it in Claude Managed Agents (beta) takes two events. Send the same `user.tool_confirmation` that other tools use, then run the tool and send `user.custom_tool_result`. In this Python example, `call_tool` is your own function:

```python
client.beta.sessions.events.send(
    session.id,
    events=[
        {"type": "user.tool_confirmation", "tool_use_id": event.id, "result": "allow"},
    ],
)
client.beta.sessions.events.send(
    session.id,
    events=[
        {
            "type": "user.custom_tool_result",
            "custom_tool_use_id": event.id,
            "content": [{"type": "text", "text": call_tool(event.name, event.input)}],
        },
    ],
)
```

The ID field differs: `tool_use_id` in the confirmation, `custom_tool_use_id` in the result.